One alert rule at a solar-panel installer's quoting agent groups all Claude API failures that mention thinking blocks, and its runbook offers one remedy: set `prefix_mismatch_behavior`. An engineer follows the runbook and the error keeps coming.

The rule is merging two separate failures, which their wording tells apart. The prefix check's error says that a block is bound to a different conversation. The modified-block error is a 400 `invalid_request_error` saying that `thinking` or `redacted_thinking` blocks in the latest assistant message cannot be modified and "must remain as they were in the original response."

Setting `prefix_mismatch_behavior` might not clear the second one. That error can arise when the blocks sent differ from the ones the API returned. With tool use, the fix is to pass back every `thinking` and `redacted_thinking` block exactly as received, including those with an empty `thinking` field.